**Q: What does a TRES invoice/bill matching session look like from start to finish?**

The `tres-invoice-bill-matching` skill in the TRES Finance plugin for Claude Code runs seven conversational steps:

1. Verify the ERP (the connected accounting system).
2. Identify the input.
3. Fetch and suggest.
4. The user picks.
5. Configure the payment account and fiat.
6. Confirm and apply.
7. Loop.

The flow is the same whether you start from a transaction hash or from an invoice or bill ID. The skill also sets the style of the conversation: it tells Claude to stay terse, show numbered options, capture your pick and move on.